Penny is a travel AI assistant whose latest generation was built on Claude, according to a testimonial in Anthropic's article "Building commerce agents with Claude." The company behind it said Penny navigates flights, hotels, cars and dozens of competing options in one conversation, then surfaces the best options and best value. It explained its choice of model this way: "that kind of reasoning is exactly what Claude models are good at."